**How to handle session IDs safely when forking the Chat SDK × Managed Agents quickstart**

This guide applies to forks of `managed-agents/chat-sdk` in anthropics/claude-quickstarts, a browser research analyst built on Vercel's Chat SDK web adapter and Claude Managed Agents sessions.

1. **Know where the ID comes from.** The page calls `POST /api/sessions`, which runs `sessions.create()`, and passes the new session ID to `useChat` as `threadId`. On the server, `adapters.web.decodeThreadId` pulls the session ID out of the thread ID for direct use. No mapping table stands between what the browser sends and the session it names.

2. **Treat that ID as untrusted.** The quickstart warns against ever trusting a conversation ID. The value becomes a path parameter in an API call made with the server's Anthropic credentials, and those credentials reach all sessions in the workspace, other agents' sessions among them.

3. **Keep the gate in place.** Every route that touches a session goes through `ownedSession()` in `src/managed-agents.ts`. It requires four things of an ID:
   - it looks like an ID;
   - it resolves;
   - it belongs to this quickstart's agent;
   - it is not archived.

   When the check fails, `/api/history` returns 404 and `runTurn`, which runs a research turn, refuses it.

4. **Route new endpoints through it.** Anything added to a fork that accepts a conversation ID from a client should have `ownedSession()` in its path.

5. **Rethink session creation on a webhook surface.** A platform that delivers messages by webhook has no browser to create the session. There the handler creates one session per new platform thread and records the mapping, either in thread metadata or in a small table. Reusing the session ID as the conversation ID is a web-only shortcut.